So that a whole team could review the work and pick up context, three healthcare companies used open Slack threads instead of direct messages (DMs) when first adopting Claude Tag (beta). Their starting setup had just one or two connectors and ran in channels for engineering, product, ops, or recruiting. Anthropic's article of September 14, 2026 says this starting point was shared by Insight Health, Tennr, and Medallion.